**My Claude Code plugins used to keep themselves current in the desktop app's local sessions, and now they don't. What could be blocking that?**

A settings error is one cause: settings errors stop plugin auto-update in the desktop app's local sessions. To find them, open a terminal in the session's folder and run:

```shell
claude doctor
```

It's also worth checking which of your marketplaces and plugins auto-update. Whichever you end up changing, auto-update or settings, quit the desktop app and reopen it afterward. If you want the new version of a marketplace plugin right away and it isn't on your claude.ai account, run `claude plugin update` for it from a terminal, once per scope, and start a new session.